Users building a wiki with Anthropic's knowledge-wiki quickstart should start the build and come back to it later instead of watching the output. That advice is written into `skill.md`, the setup instructions Claude follows for this example in anthropics/claude-quickstarts (`managed-agents/knowledge-wiki`). All of the work sits in a single long-running Jupyter cell, which announces every phase and thread as it begins. In the notebook `distill_documents_into_knowledge_wiki.ipynb`, that cell is called "Run the build".